**Q: How much of our JSON payload builder survives a move from the Claude API to Claude in Amazon Bedrock? And where does the region go?**

The body's shape carries over. Claude in Amazon Bedrock takes the same request body shape as the Claude API, with fields such as `model`, `max_tokens` and `messages`:

```json
{
  "model": "anthropic.claude-opus-5-5",
  "max_tokens": 1024,
  "messages": [{"role": "user", "content": "Hello, Claude"}]
}
```

Streaming uses standard SSE (server-sent events). The AWS region sits in the hostname of the `bedrock-mantle` endpoint, following this pattern:

```
https://bedrock-mantle.{region}.api.aws/anthropic/v1/messages
```

With `us-east-1` filled in, requests go to `https://bedrock-mantle.us-east-1.api.aws/anthropic/v1/messages`. Authentication is AWS-native: you sign requests with AWS credentials or send a bearer token.